Ingrid, a graduate student writing analysis scripts, was working in Claude Code at her own terminal when a menu she hadn't asked for appeared, listing ways to carry on. She wondered whether she had pressed a key by accident.

She hadn't. Claude Code can open the `/rate-limit-options` menu on its own when you hit a usage limit at your own terminal. It is the same menu she would get by typing the command: ways to keep working when a claude.ai usage limit blocks a request, namely waiting and continuing automatically at the reset, adding usage credits, or upgrading the plan.

```
/rate-limit-options
```

Ingrid can bring the menu up herself with that command. It requires a claude.ai subscription, and the wait-and-continue rows need Claude Code v2.1.234 or later.